**`claude self-hosted-runner` in Claude Code**

`claude self-hosted-runner` is a command added in version 2.1.224 of Claude Code, Anthropic's agentic coding tool. It provides the feature that the changelog calls self-hosted environments: the command turns a user's own machines or containers into a place where Claude Code web, mobile and desktop sessions can run. The feature is offered on Team and Enterprise plans.

```bash
claude self-hosted-runner
```